An organization with as few as two people could meet the Claude Team plan minimum after Anthropic lowered it in the year leading up to October 26, 2026. Over that same year, nonprofits gained the models available on standard Team and Enterprise plans, and they received Claude Code at no additional cost. Anthropic described all three as changes to its nonprofit plans, made while working directly with nonprofits.